`fastMode` is a Boolean key in Claude Code's settings that controls fast mode, an option that gives faster responses at a higher cost per token. With `true`, Claude Code turns fast mode on for sessions where it's available. With `false`, fast mode stays off. The key is unset by default, which also leaves fast mode off. It can go in any settings file: user (`~/.claude/settings.json`), project (`.claude/settings.json`), local (`.claude/settings.local.json`) or managed. On Fable 5.2, a saved `true` also requires running `/fast` while using that model.

```json
{
  "fastMode": true
}
```